An invoice-layout service wants every client job to start in a clean container. The developer has a launch script and an image, and is unsure what runs on the host and what the image should start.

For self-hosted Claude Managed Agents, the `ant` CLI splits the job across two commands. On the host, the poller watches Anthropic's work queue and runs your script once per work item:

```sh
ant beta:worker poll --environment-id env_... --on-work <script>
```

The script spins up a fresh container, whose entrypoint is the second command:

```sh
ant beta:worker run --workdir <dir>
```

One case changes the entrypoint. The CLI worker does not mount memory stores, the Anthropic-held content that is copied into a sandbox and synced back. If a session needs them, start the SDK worker (`EnvironmentWorker.handle_item()` in Python) in the container in place of `ant beta:worker run`.